**Why a cost code can be disputed**

A department head may object that $300 billed to `CC-4410` paid for another team's task. The report can't settle that, because Claude never verifies whether work fits the claude.ai project it was done in or the project tag (a label such as `cost_code`) on that project. Users make both choices. Usage and Cost Analytics API reports by project and project tag, in beta for Claude Enterprise organizations with access to project tags, therefore carry self-reported projects and tags.